Security and compliance updates form one of the five uses of Claude Code on Anthropic's code modernization page. Anthropic says teams use Claude Code to identify vulnerabilities and patch them. The claim includes a condition: the work is done while maintaining the regulatory compliance patterns that are embedded in legacy systems.